When an administrator knows a person's email address but not their member ID, the Claude Enterprise Admin API can locate the member from the address alone. The address doesn't have to be typed exactly: the comparison is case-insensitive, and a common variant such as `jane+hiring@example.com` is treated as a match for `jane@example.com`. This lookup is the `email` filter on the member list endpoint, `GET /v1/organizations/users`. In Python:

```python
client = anthropic.Anthropic()

for user in client.organization.users.list(email="jane@example.com"):
    print(user.id)
```